A QA engineer told Claude Code to report every failing test, one at a time, to the session fixing bugs in a neighboring terminal. Dozens of tests failed within seconds. The first reports went through, and then sends began to be refused.

This is the burst limit in cross-session messaging, the Claude Code feature that delivers text from one session to another. Once a rapid burst of messages to one session on the same machine reaches what that session's inbox accepts, Claude Code refuses further sends in the sending session. The refusal names the burst and tells Claude to batch the rest into one message or wait.

A prompt that avoids the burst:

```text
Send the remaining test failures to the other session as one message
```

Messaging requires Claude Code v2.1.224 or later on macOS, Linux and WSL 2, or v2.1.234 or later on native Windows.